`tool_use` as a stop reason and `tool_use` as a block type are different signals in the Claude API. Only the stop reason clears tool calls to run, and on a stream they also wait for the `message_stop` event. The block alone proves little, because the final message from a stream helper can end with one whose input is incomplete. Even a successful response can hold fewer calls than Claude made.

```python
if response.stop_reason == "tool_use":
    ...  # run the tool calls
```